Choose a custom content document when the Claude API's citations feature needs finer control over granularity, meaning the size of the smallest piece Claude can cite. Plain text and PDF documents are automatically chunked into sentences by default. A custom content document skips that step, and the API uses your content blocks as they are. Bullet points and transcripts are examples of material where this control is useful.